**What dynamic workflows are suited to**

Dynamic workflows, part of multiagent orchestration in Claude Managed Agents (beta), are meant for work that consists of many pieces. Typical cases are a review of hundreds of documents and a cross-check of many sources. The agent writes a program that runs many agents, and the server executes it in the background as a workflow run. Since those agents can be active at the same time, a long task can complete sooner than it would with one agent doing each piece in turn. On Amazon Bedrock the `multiagent_20261001` type that carries the feature isn't available.